After a bicycle shop's fitting assistant handed a chat from Claude Fable 5.1 to Claude Opus 5, earlier reasoning went unused. The developer spent an afternoon diffing the message history for accidental changes and found none.

The history was never the cause. The first test that the Claude API applies to a replayed `thinking` block is the model check. A block's `signature` records which model produced it, and the API asks whether the model now reading is that same model or one of a fixed set of other models that read its blocks. Only after that does it run the prefix check for an unchanged conversation.

Claude Opus 5 is outside the set for Claude Fable 5.1's blocks, so as of 2026-09-03 they are dropped from that request, which still succeeds. The reverse works: Claude Fable 5.1 reads Claude Opus 5's blocks. Anthropic's Preserved thinking page lists the pairs.